Before adding anything to Claude, Tomasz, a freelance advertising consultant, likes to know which pieces come in the box. He is considering a plugin for ad work and wants to check its parts against the jobs he does each week.

The Claude marketplace page for the AdWhispr Ads & Marketing Agent shows six items under "What's included":

- `ads-manager` manages and optimizes the user's own ad accounts from chat.
- `agency-multi-account` runs several clients' ad accounts from one chat.
- `brand-vs-brand` puts two brands' ad strategies side by side.
- `budget-reallocation` moves ad budget from losers to winners with evidence and explicit approval.
- `campaign-review` reviews, manages and optimizes the user's own campaigns.
- `chatgpt-ads` launches and manages ChatGPT ads (OpenAI Ads).

Because Tomasz serves several clients and often compares rivals, `agency-multi-account` and `brand-vs-brand` match his week most closely.